Which credentials does a Claude SDK need on Google Cloud, which settings apply, and which features will not be there? For the Anthropic managed offering of Claude Models on Google Cloud, the answers to all three questions are collected at `https://platform.claude.com/docs/en/build-with-claude/claude-models-on-google-cloud/anthropic-managed.md`. The same page shows, language by language, the client that this offering uses, which is called `AnthropicGoogleCloud`.